Beta headers on Claude Platform let a developer use experimental features and new model capabilities before those become part of the standard API. Claude Managed Agents gives a concrete case: its agent configurations, which are reusable and versioned agent definitions, are in beta on every model, and the beta header required to use them is `managed-agents-2026-04-01`.